**Q: If an S&P Global banking tear sheet runs long, I figure everything under M&A Activity is fair game for trimming. True?**

A: Only part of it is. The Investment Banking / M&A reference of S&P Global's tear-sheet skill allows the Comparable Sector Transactions table (precedent deals) to be cut to stay within two pages, but the company's own transactions are protected. Four parts are never cut for length: Business Overview, Revenue & Segment Breakdown, the core Financial Summary, and the company's own transactions in M&A Activity. The protection covers the core of the Financial Summary; the Capital Structure sub-table beneath it can still be reduced by merging Net Debt/EBITDA into the summary as a single row.